Advisor validation in Claude Managed Agents (beta; advisors aren't offered on Amazon Bedrock) returns a 400 error for two mistakes. The first is a name clash: while `advisor` is enabled, neither `subagents.predefined_agents` nor `workflows.predefined_agents` may contain an agent literally called `anthropic.advisor`. The second is an invalid pairing between the agent's model and the advisor model, rejected when the agent is saved and again when a session is created. Separately, the advisor, which is the model the primary thread consults for guidance, can't be listed in either `predefined_agents` list.